Wide edits to a spreadsheet should begin from a trusted copy of the workbook, and each request should say exactly what to change. "Flex the growth rate from 5% to 10% and show me the impact on terminal value" names the input, the range, and the result wanted. Working from a trusted copy and being specific are both recommended practices for using Claude for Excel safely and effectively.